A Claude Sonnet 5.6 response can end without a single word of answer text. The explanation lies in how the Messages API counts thinking on this model: those tokens are charged as output and use up the `max_tokens` allowance (`maxTokens` in Java and PHP, `MaxTokens` in C# and Go). If thinking consumes the allowance first, generation halts before the answer begins. Code detects the case by inspecting why the response ended, which is reported as `stop_reason: "max_tokens"`.